Future sign-ins go to whichever account you attach a user's Claude identity to, so attaching it to the wrong one misdirects the user from then on. That can happen when another person has tricked the user's browser into logging in to a different account; a sign-in link sent by email is one way to do it. For this reason, letting a logged-in user add Sign in with Claude, a beta service, to an existing account requires additional steps beyond the standard flow.